**Usage and Cost Analytics API: required IAM actions on AWS**

The Usage and Cost Analytics API on Claude Platform on AWS has a usage route and a cost route, each with its own action in the `aws-external-anthropic` namespace. The two actions are scoped to the account. A statement that grants them should say `Resource: "*"`, since a workspace ARN in that position has no effect.

```text
ListAccountUsage   GET /v1/organizations/analytics/usage
ListAccountCost    GET /v1/organizations/analytics/cost
```